**Our company uses Claude through AWS AI Factories, and I've always assumed AWS is our single point of contact for everything. I have a question about our agreement with Anthropic, so I should ask our AWS account team, right?**

That question should go to your Anthropic account team. If you use Claude via AWS AI Factories, the right contact depends on the topic. Questions about your Anthropic agreement are for your Anthropic account team. Service issues are the part that AWS handles, through AWS Support or your AWS account team. Your assumption holds when the service has a problem, but since you're asking about the agreement with Anthropic, contact the Anthropic side.